A 200 status after moving a support chat off Claude Haiku 5.5 does not prove that the new model saw the earlier reasoning. Claude Fable 5.1 or Claude Opus 5, for instance, would answer with Claude Haiku 5.5's `thinking` blocks dropped under the Claude API reason `model_binding_mismatch`, as would any model outside a short list. The other models that do read those blocks are Claude Mythos 5.2, Claude Fable 5.2, Claude Opus 5.6, Claude Opus 5.5, Claude Sonnet 5.6 and Claude Sonnet 5.5.